**The `get_quote` tool definition**

`get_quote` is the client-side tool (one that the application runs) in Anthropic's Python customer support chatbot for the Claude API, which uses `claude-opus-5-6`. Its description reads "Calculate the insurance quote based on user input. Returned value is per month premium." It has five parameters, all required. `make` and `model` are strings, while `year`, `mileage` and `driver_age` are integers.

```python
"properties": {
    "make": {"type": "string", "description": "The make of the vehicle."},
    "model": {"type": "string", "description": "The model of the vehicle."},
    "year": {"type": "integer", "description": "The year the vehicle was manufactured."},
    "mileage": {"type": "integer", "description": "The mileage on the vehicle."},
    "driver_age": {"type": "integer", "description": "The age of the primary driver."},
},
"required": ["make", "model", "year", "mileage", "driver_age"],
```